"Why won't this setting save?" asks an engineer at a translation-management service, who has tried twice to switch on Anthropic's safeguards program for a workspace and has been refused both times.

She is turning on Enterprise Frontier Safeguards (EFS) on Claude Platform, and two conditions lead Anthropic to refuse that change. The same two conditions block turning off Anthropic Human Review on a workspace.

The first is that the Compliance API is off. The fix is to turn on the Compliance API and then make the change again.

The second is that the target is the Default Workspace. Anthropic refuses to turn on EFS or turn off Human Review there, so the fix is to use a workspace other than the Default Workspace.

She should check both conditions, because either one is enough to cause the refusal.